After years on a team that commented every line, Oleksandr contributes to Anthropic's Ruby SDK and annotates his patch just as heavily. A reviewer flags the comments themselves, which surprises him.

The anthropic-sdk-ruby `CLAUDE.md` asks for comments and YARD documentation in moderation. They are worth writing for the non-obvious, such as an invariant, a wire-format reason or the admission rule for a lookup table. They shouldn't restate what the code does or narrate its history, and over-documenting the obvious is its own review finding.

The guide also sets wording rules. Param docs read "Defaults to `ENV["…"]`, otherwise …" and skip internal mechanics. Product names in prose follow the public docs, while identifiers, env vars and error strings never change for a rebrand. Oleksandr deletes the comments that only paraphrase code and keeps the one explaining a wire-format constraint.